A help-desk bot for an accounting package runs as a single agent on Claude Managed Agents (beta). Its developer avoided adding reviewer subagents, but wrapped the bot in her own loop: after each reply, her server opens a second session that grades the answer and requests another if the grade is low.

Moving the review into the client changes where it runs, while the extra cost remains on every answer. For an agent that answers one question at a time, a client-side second pass should be avoided just as a roster of checker agents should. That covers a re-check loop, another session, or another model call that checks the answer, votes on it or asks for a different one.

She removes the grading session and instructs the agent, in its `system` prompt, to check its own work before it replies. A check in her own code that calls no model remains fine.